"Why am I supplying a certificate if the link is already encrypted?" A developer at a film post-production house raises this while connecting Claude to the render-queue MCP (Model Context Protocol) server on the studio network.

MCP tunnels on Claude Platform, a research preview that requires requesting access, use two TLS layers with different reach. Outer mTLS carries the MCP request from the Anthropic back end to the tunnel edge, the Cloudflare servers that the studio's connector dials. Inner TLS is a second handshake, carried inside the tunnel's plaintext WebSocket stream. It begins at Anthropic's back end, continues past the edge and the cloudflared connector, and terminates at the proxy, Anthropic's routing container running in the studio's network.

His certificate serves that inner layer. The proxy presents it during the handshake, and it must be signed by a CA he registered on the tunnel.